Friday's update to a travel agency's itinerary plugin formats dates wrongly, and the developer is hunting for an undo button that restores Thursday's build.

For an organization-owned plugin, the Claude Enterprise Plugins API handles rollback and promotion with one call. Every upload is an immutable version, and `served_version_id` points to the one members get. The developer finds Thursday's version in the history, then sends the update with `served_version_id` set to it:

```
GET  /v1/organizations/plugins/{plugin_id}/versions
POST /v1/organizations/plugins/{plugin_id}
```

Rolling forward to a fixed build works the same way, with the later version.

The call has a permanent side effect: it sets `served_version_pinned: true`. A pinned plugin can never be unpinned, only pinned again to the same version or another one. From then on, new uploads through the API are stored but not served until someone chooses them. On member-owned plugins, choosing the served version returns `403`.